**I've got a function returning my Idira SWA JWT-SVID. Where does it plug into the Anthropic Python client?**

It goes into `WorkloadIdentityCredentials`, imported from `anthropic`, which you pass as the client's `credentials`. For Workload Identity Federation with Idira Secure Workload Access (SWA), the function is the token provider that supplies the JWT-SVID, your workload's short-lived identity token. Four IDs accompany it, for the federation rule, organization, Anthropic service account and workspace, each read from an environment variable. Set `SPIFFE_ENDPOINT_SOCKET` to the SWA Agent socket too, so `JwtSource` can connect.

```python
import os
import anthropic
from anthropic import WorkloadIdentityCredentials
from spiffe import JwtSource  # pip install spiffe

jwt_source = JwtSource()


def fetch_jwt_svid() -> str:
    return jwt_source.fetch_svid(audience={"https://api.anthropic.com"}).token


client = anthropic.Anthropic(
    credentials=WorkloadIdentityCredentials(
        identity_token_provider=fetch_jwt_svid,
        federation_rule_id=os.environ["ANTHROPIC_FEDERATION_RULE_ID"],
        organization_id=os.environ["ANTHROPIC_ORGANIZATION_ID"],
        service_account_id=os.environ["ANTHROPIC_SERVICE_ACCOUNT_ID"],
        workspace_id=os.environ.get("ANTHROPIC_WORKSPACE_ID"),
    ),
)
```